When speed and spending are the main constraints on a search pipeline feeding Claude, Voyage AI by MongoDB has an option at both stages. Embed text with `voyage-4-lite` and rank the results with `rerank-3-lite`; both are optimized for latency and cost. If the priority shifts toward a middle ground between quality and efficiency in general-purpose or multilingual retrieval, the embedding model to use is `voyage-4`. For the top retrieval quality on that kind of content, the choice is `voyage-4-large`.